A less obvious cause of `each tool_use must have a single result`, a 400 error in the Claude Messages API, is a missing response. The error fires when two results for one async tool call have no response from Claude between them in `messages`. That gap can come from the application itself, when it leaves out a response because the response was empty or because `max_tokens` cut it off. The fix depends on whether the older result is the call's first running result, a progress update or a final result.